# The `send_query` function: an observability agent as a module

An observability agent, in the Claude Cookbook notebook published on September 12, 2025, is a Claude Agent SDK (Python) agent connected to the GitHub MCP server so that it can inspect a repository's CI health. MCP, the Model Context Protocol, is the open standard that gives the agent its GitHub tools. The notebook's full example examines facebook/react and requests the current status and trigger, any failing jobs or tests with their severity, worrying patterns such as long duration or flaky history, and actions ranked critical, high, medium or low. The output is meant to be a concise summary for an on-call engineer.

The Cookbook also packages this pattern in the module `observability_agent/agent.py`, whose async function `send_query` reduces a check to one awaited call:

```python
from observability_agent.agent import send_query

result = await send_query(
    "Check the CI status for the last 2 runs in anthropics/claude-agent-sdk-python. Just do 3 tool calls, be efficient."
)
```

Three helpers from the Cookbook's `utils.agent_visualizer` module work inside the function:

| Helper | Role within `send_query` |
|---|---|
| `reset_activity_context()` | Runs automatically when each query starts |
| `print_activity()` | Shows real-time feedback while the agent executes |
| `display_agent_response()` | Renders the final result, controlled by the `display_result` parameter |

A follow-up question stays in the same conversation when the call passes `continue_conversation=True`:

```python
result1 = await send_query("What's the current CI status for facebook/react?")
result2 = await send_query(
    "Are there any flaky tests in the recent failures? You can only make one tool call.",
    continue_conversation=True,
)
```

The second prompt mentions "the recent failures" without naming the repository again.